Skills, telemetry destinations, and workspaces each have a `beta_`-named type in the Anthropic Terraform provider that is usable on two cloud platforms, Claude Models on Google Cloud (Anthropic managed) and Claude Platform on AWS. Those types are `anthropic_beta_skill`, `anthropic_beta_telemetry_destination`, and `anthropic_beta_workspace`. Compliance settings and models are available on either platform as well, the first through `anthropic_compliance_settings` and the second through the `anthropic_models` data source.